**`allowMobileSimulatorToolsOutsideSandbox`**

`allowMobileSimulatorToolsOutsideSandbox` turns Claude's iOS Simulator tools back on for organizations that require the sandbox in managed settings. It matters on Claude Desktop v5.1231.0 or later, where `sandbox.enabled: true` with `sandbox.allowUnsandboxedCommands: false` turns those tools off. Set it to `true` in each place where both `sandbox` keys are set, because the desktop app checks claude.ai and the Mac separately. Warning: the build scripts and apps that Claude runs with the simulator tools run on the Mac outside the sandbox. The iOS Simulator pane is a public beta in Claude Code Desktop on macOS.